Looking up ByteDance's social media app by its brand name in S&P Global returns the wrong business: a small company in the Netherlands called Lemon8 B.V. The app has no rounds of its own to find either, since ByteDance's apps are subsidiaries that do not raise funding independently. For these reasons the funding-digest skill of the S&P Global plugin, in its list of starter companies by sector, marks "Lemon8" with the instruction "Do not use."